Safety Cases that are still open on a workspace should be finished before you touch that workspace's customer-owned Amazon S3 bucket in Enterprise Frontier Safeguards (EFS, in beta). The sequence has three parts: respond to each open case, wait until the cases close, and only then change or remove the bucket. Sending a response isn't enough by itself, because the cases also have to close. If the bucket changes first, Anthropic might not read your response file.